`client.beta.memory_stores.memories.update(mem_id, memory_store_id=..., path=..., content=...)` in the Claude API Python SDK mutates an existing memory, a text file in a Managed Agents memory store (public beta). It is addressed by the `mem_...` ID, not by path. A call can change `content`, `path`, or both. Its counterpart, `memories.create`, is addressed by path and serves a path that is not yet occupied.